Platform support for Claude refusals and fallback (classifier declines and retries on another model) is listed as stable on seven platforms:

- Claude API
- Amazon Bedrock
- Amazon Bedrock (bedrock-runtime)
- Claude Platform on AWS
- Claude Models on Google Cloud (Anthropic managed)
- Claude Models on Google Cloud (Google managed)
- Microsoft Foundry

That status doesn't extend to two of the retry approaches: server-side fallback and client-side fallback remain in beta.